The MVP scope document, as Anthropic's guide "The Founder's Playbook: Building an AI-Native Startup" describes it, is written with Claude's help before a single feature of the minimum viable product (MVP) gets built. It has three parts: what the product does, what it deliberately does not do, and feature amendment criteria, meaning the specific evidence from real users that would justify adding something new. The guide's MVP stage chapter prescribes it because it counts scope creep without friction among the defining failure modes of AI-era MVPs.